An operations engineer at a payments startup manages the company's own encryption key for Claude Platform. After a colleague tightened permissions in the key management service, nobody noticed for a while that the service was rejecting the key. The engineer wants an alert next time.

Organization webhooks, which are in beta, gained two event types for this on November 16, 2026:

- `external_key.failed` is sent when the organization's key management service keeps refusing a customer-managed encryption key.
- `external_key.recovered` is sent when the key works again.

The engineer can have the webhook receiver open an incident when `external_key.failed` arrives and close it on `external_key.recovered`. The failure event describes continued refusal by the key management service, so that service is the place to begin investigating.